A clinic software vendor is adding visit-note summaries, using Claude through Microsoft Foundry on text that contains patient records. The project plan lists two approvals to obtain before launch, one for handling health data and another for legacy zero data retention (Legacy ZDR), on the theory that the first is incomplete without the second.

Only the first belongs in the plan. For an organization that handles protected health information (PHI), HIPAA readiness is the arrangement to use with Claude in Microsoft Foundry, and Legacy ZDR isn't also needed.

The team can drop the Legacy ZDR request and work on the HIPAA readiness conditions: a Business Associate Agreement (BAA) with Anthropic, the HIPAA configuration enabled on the Azure subscription, and a BAA with Microsoft if the deployment is hosted on Azure. HIPAA readiness has exclusions, which the team should check before sending any PHI.